An engineering manager, Oyelaran, is writing an onboarding note and keeps getting tangled: new hires ask whether "Claude" and "Claude Code" are the same thing, and why one can edit their files.

The term that untangles it is agentic harness: the tools, context management and execution environment that turn a language model into a capable coding agent. Claude Code is the harness, and Claude is the model inside it.

His note can list what the Claude Code harness supplies around the model:

- file access
- shell execution
- permission gating
- memory loading
- the loop that chains actions together

So when a new hire sees a file being edited or a shell command running, the note can explain that Claude Code is providing those abilities to Claude, the model it contains.